A junior web developer at a travel agency is adding shared browsing to the booking site. To save time, he plans to create one access token in the browser's JavaScript and let both the traveler and the support agent use it.

The "Two Roles Pattern" guide for the Zoom Cobrowse SDK, part of the Zoom plugin in Anthropic's knowledge-work-plugins repository, advises against both halves of that plan. Its instruction reads: "Use separate JWTs for each role and keep token generation on the server."

Cobrowse has a customer role (`role_type=1`) and an agent role (`role_type=2`), so he needs two JWTs instead of one. His backend should generate both. In the guide's recommended layout, `POST /api/customer/start` produces the customer token, and `POST /api/agent/connect` issues the agent token once the PIN has been validated.